**My site looks fine at every phone preset in Chrome DevTools. That means it will look the same on real phones, right?**

No. Anthropic's article "Build responsive web layouts" calls browser simulators, such as the responsive design mode in Chrome DevTools, a useful approximation that doesn't perfectly replicate actual device behavior. Touch targets that seem adequate in desktop dev tools often feel cramped on real phones. Changes in viewport height caused by notches, dynamic toolbars and soft keyboards can produce layout issues that simulators miss entirely. The article's example is a fixed-position footer: it looks fine in Chrome's device emulator, yet it might cover important content when the iOS Safari address bar expands.